# Code review: wrong arguments and wrong methods with the Anthropic TypeScript SDK

A pull request adds four helper calls that use the Anthropic TypeScript SDK client, `client`.

```ts
// 1. Read one version of a skill
client.skills.versions.retrieve(skillID, { ...params });
// 2. Remove one old version
client.skills.delete(skillID, { ...params });
// 3. Get a file's content
client.files.retrieveMetadata(fileID, { ...params });
// 4. Change a user profile (sends PATCH)
client.userProfiles.update(userProfileID, { ...params });
```

**Call 1** passes the wrong first argument. Under `client.skills.versions`, `create` and `list` start with the skill ID, but `retrieve` and `delete` start with the version. Both of those use /v1/skills/{skill_id}/versions/{version}, and `retrieve` returns a `SkillVersion`.

**Call 2** targets the skill itself. `client.skills.delete` sends DELETE /v1/skills/{skill_id} and returns a `DeletedSkill`. It belongs with the skill-level methods: `create` (POST /v1/skills) and `retrieve` (GET /v1/skills/{skill_id}), which return a `Skill`, and `list`, which returns a `SkillsPageCursor`. Removing a single version is the job of `client.skills.versions.delete`, whose result is a `DeletedSkillVersion`.

**Call 3** fetches a description of the file, not its content. `retrieveMetadata` is GET /v1/files/{file_id} and returns `FileMetadata`. The content comes from `download`, which requests GET /v1/files/{file_id}/content and returns a `Response`.

**Call 4** is correct, but its comment is not. The update goes out as POST /v1/user_profiles/{user_profile_id}, not PATCH or PUT, and returns a `UserProfile`, just as `create` and `retrieve` on `client.userProfiles` do.

The revised version:

```ts
client.skills.versions.retrieve(version, { ...params });
client.skills.versions.delete(version, { ...params });
client.files.download(fileID, { ...params });
// Change a user profile (sends POST)
client.userProfiles.update(userProfileID, { ...params });
```